**Learning which tools an MCP server offers**

To find out which tools, resources and prompts a Model Context Protocol (MCP) server exposes, a client calls `tools/list`, `resources/list` and `prompts/list` at runtime with the logged-in user's identity; nothing currently replaces those operations. The answer can differ with the authenticated user, the session, configuration, feature flags or deployment state. Because a fixed document cannot capture that reliably, these primitives were deliberately left out of the MCP Server Card, the pre-connection metadata document from SEP-2127 (Final, created on 2026-01-21).